**Q: Delight.ai roadmap?**

When Anthropic interviewed Clara Park, a software engineer on Sendbird's AI/ML team, she named three next directions for Delight.ai's customer support AI agents. She called Zero-Touch Improvement the biggest: an agent that learns continuously and gets fixes without a human in the loop. Voice was the second, an area where she said latency is the product. Memory came third, so that an agent already knows a returning customer's history and what has been resolved. Park presented all three as where the team was taking the product next.